Whether a slash command receives a phrase or a single target determines which placeholder it uses in the simple examples of Anthropic's plugin-dev command-development skill. A call such as `/quick-fix typo in error message` or `/research API authentication patterns` passes a free-text description, and those two commands insert it with `$ARGUMENTS`. A call such as `/explain src/utils/cache.ts` names one thing to examine, so that command refers to its first positional argument using the @ file syntax, written `@$1`, as in its line `Explain @$1 in detail`.